`ant auth login --profile admin --admin` is an admin sign-in for Claude Platform's `ant` CLI. It can make changes across the whole organization, whereas a usual sign-in works in one workspace. The command also makes `admin` the CLI's active profile, and other shells use that profile too. Clients in those shells that rely on the active profile, such as the `ant` CLI itself, can run as an admin until the profile is switched back.